# Timeline: A Cookbook Proposal from Idea to Pull Request

This timeline traces a proposal for a new notebook in Claude Cookbooks (`anthropics/claude-cookbooks` on GitHub), as laid out in the repository's `.github/ISSUE_GUIDELINES.md` file.

**Before submitting.** The guidelines ask for three things ahead of any issue: a search of existing issues, a check of the Claude Documentation at docs.claude.com, and a review of CONTRIBUTING.md, which covers development setup and contribution guidelines.

**Drafting.** A strong proposal states the problem it solves for users, names the API/SDK features it demonstrates, and says what users will learn. It also outlines the notebook's high-level structure and explains how the notebook differs from existing cookbooks.

**Stage 1, Triage.** The maintainers label and categorize the issue.

**Stage 2, Discussion.** They may come back with clarifying questions.

**Stage 3, Decision.** For proposals, they indicate whether the idea fits their roadmap.

**Stage 4, Action.** Accepted items get scheduled for work or for pull request (PR) review.

**Writing the code.** Contributors turn again to CONTRIBUTING.md, this time for setup instructions, code quality standards, PR guidelines and testing requirements. The PR review process is described in that same file.

**How long it takes.** The maintainers say they review proposals periodically and that complex ones may take longer. Bug reports have a more specific target, which is triage within a few days, stated as an aim. Anyone with a question along the way is advised to consider Discord, where community responses come faster.